**Explore-phase look-fors in `k12-lesson-plan-creation`**

Look-fors are entries in the Explore phase of a math lesson plan under Anthropic's `k12-lesson-plan-creation` skill. Each one names a student response, says why it matters, and says what to do with it. The skill's math guidance calls for 3 or more of them. There is also a conditional rule: if the anchor task admits more than one correct response or equation, one look-for must state this explicitly so that the teacher accepts all of them.